The session check before Step 3 guards the code exchange when a logged-in user adds Sign in with Claude (beta) as a login method. Step 3 sends the callback's one-time code to the token endpoint for an ID token. Ahead of it, the app confirms that the account stored when the form was submitted is still the one logged in to this browser's session. If a different account is logged in, or no one is, the app redirects to an error page and doesn't exchange the code.